No organization had to do anything, and none lost capacity, when Claude API limits changed on June 26, 2026; most landed in a higher tier. After that date, Claude Haiku and Claude Sonnet had the same rate limits as Claude Opus at each tier. The Claude Console page platform.claude.com/settings/limits showed an organization its current limits and which of three consolidated usage tiers it held: Start, Build, or Scale.